**Q: I've handled these disputes for years, and on this one we want to go on offense, either by pre-empting the sender or by attacking their registration. I expect the ip-legal cease-and-desist skill will at least write the first draft of the filing?**

It is told not to. When receive mode of `/ip-legal:cease-desist`, in Anthropic's claude-for-legal repository, lands on pre-empting or on filing to cancel, the instruction to Claude is to escalate to outside counsel and "do not draft." Pre-empting here means a declaratory judgment (DJ) action, and a TTAB cancellation is the named form of filing to cancel. The escalation follows the IP litigation row of your practice profile, the configuration file that the plugin's cold-start interview writes.